CSAM screening is the one exception to the human-review requirement for preserving records outside a customer-managed encryption key (CMEK). Preservation here means that Anthropic keeps specific records under Anthropic-managed encryption, which it may do in three narrow cases. For anything other than CSAM screening, a human reviewer has to make an explicit decision to preserve, and the preservation follows Anthropic's retention policy for commercial data.